Context editing, the Claude API feature that clears stale tool results and thinking blocks, is in beta. SDK calls go through `client.beta.messages.*` with the beta `context-management-2025-06-27`. The configuration lives in `context_management.edits`, where a strategy type says what to clear. For example, this request fragment selects the strategy for old tool results:

```json
{"context_management": {"edits": [{"type": "clear_tool_uses_20250919"}]}}
```